When a deal calls for a one-page teaser that presents a company anonymously, the Investment Banking plugin in Anthropic's anthropics/financial-services repository on GitHub has a command for drafting it. That document, known as a blind teaser, is produced by `/teaser [company]`, which the plugin's README describes as "Anonymous one-page company teaser". The user supplies the name of the company as the argument, and the command's argument hint reads `"[company name]"`.